**The `id` path parameter of Get Slack Workspace**

`id` is the one path parameter of Get Slack Workspace, the beta Claude API endpoint that fetches a Slack workspace connected to Claude Tag. It fills the last segment of the URL:

```
GET /v1/organizations/claude_tag/slack_workspaces/{id}
```

The value is a string that identifies the workspace, and it begins with the prefix `slws_`. The endpoint uses it to decide which workspace and settings to return.